Leaving the Development Partner Program, Anthropic's optional program for sharing Claude Code sessions, takes four steps on a prepaid-billing account. They are for an admin whom the organization has authorized to enter into agreements.

1. In the Claude Console, go to the Data privacy page. If a Data controls page opens instead, scroll down.
2. Find "Join our Development Partner Program to help improve Claude."
3. Click "Leave."
4. Click "Leave Development Partner Program" to confirm.

Anthropic retains previously shared data for up to two years, and the organization can't rejoin from the Claude Console after leaving.